**How do I connect to a local MCP server before using the Anthropic helpers?**

The beta MCP helpers in the Anthropic TypeScript SDK seem to expect an MCP client and data fetched through it. Where does that client come from if my server is a local command?

**Answer:** It comes from the Model Context Protocol (MCP) package `@modelcontextprotocol/sdk`. Import `Client` and `StdioClientTransport` from their separate paths, give the transport the server's command and arguments, and connect:

```typescript
import { Client } from "@modelcontextprotocol/sdk/client/index.js";
import { StdioClientTransport } from "@modelcontextprotocol/sdk/client/stdio.js";

const mcpClient = new Client({ name: "my-client", version: "1.0.0" });
await mcpClient.connect(new StdioClientTransport({ command: "mcp-server", args: [] }));
```

After connecting, call `getPrompt()`, `listTools()` or `readResource()` on `mcpClient`. Hand the results to helpers such as `mcpMessages` or `mcpTools` from `@anthropic-ai/sdk/helpers/beta/mcp`.